**Classes defined by conditions: how Claude reads support tickets**

A ticket class can be specified in two ways. The first is by examples: a collection of past tickets carrying that label. The second is by a condition, such as "the customer wants to send back an item they already received." Claude excels at applying underlying rules when classes are defined by conditions rather than examples. Traditional machine learning (ML) often relies on simple pattern matching or on bag-of-words models, which represent a text by the words it contains. When classification rules rest on semantic understanding, an LLM such as Claude is the better fit.

Take the message "The jacket is lovely but it swallows me whole, what now?" It never uses the word "return," yet its meaning arguably satisfies the condition above. Free-form text of this kind often gives traditional ML models trouble and demands extensive feature engineering. Claude classifies from content and context instead of strict ontological structures.

The same ability matters for outliers and ambiguous tickets. Traditional ML systems frequently misclassify them or default to a catch-all category. Claude interprets context and nuance better, potentially reducing the misrouted or unclassified tickets that require manual intervention.

Useful conditions come from the people who route tickets today. Before automating, ask the support team how it handles edge cases and ambiguous tickets, how it prioritizes, and where existing automated rules or workflows fail. Ask as well what determines the SLA or service offering, and whether routing selects a support tier or product specialist. A fuller picture of human handling helps you work better with Claude on the task.